**Q: I gave `web_search` an `allowed_domains` list in Claude Managed Agents and figured `web_fetch` would inherit it. It just read a page from a site I never listed. Bug?**

No, nothing is inherited between the two. Domain filters in `agent_toolset_20260401` belong to the individual tool, so a list on the `web_search` entry says nothing about what `web_fetch` can open. Give `web_fetch` a list of its own. The two need not match, or even be the same kind. These `configs` entries confine search to two sites, while fetch only avoids one host:

```json
[
  { "type": "web_search", "name": "web_search", "enabled": true,
    "allowed_domains": ["docs.example.com", "arxiv.org"] },
  { "type": "web_fetch", "name": "web_fetch", "enabled": true,
    "blocked_domains": ["ads.example.com"] }
]
```

Mixing works across tools only: one entry takes either `allowed_domains` or `blocked_domains`, never both.